**The conformance maintainers know the MCP test suite better than anyone. Why aren't they the ones deciding whether a SEP is tested well enough?**

SEP-2484 (created 2026-03-27) looked at that arrangement for the Model Context Protocol and turned it down. Because conformance tests gate the move to `Final`, letting conformance maintainers judge sufficiency would concentrate veto power in a group that was not elected to approve specification changes.

The job goes to the SEP's sponsor instead, and the traceability file makes it practical. That file lists every normative requirement alongside either a check or a documented exclusion, so the sponsor can verify completeness without reading any test code. The test code itself still goes through the conformance repository's normal PR review.